**New to multiagent setups. After the verifiers run, what does the main agent actually get back?**

In the Python orchestration-mode example for the Claude API, the Workflow tool runs subtasks as parallel subagents, has a second wave try to refute each result, and returns one text result. Every subtask appears as a pair: the output under `[agent N: task]`, then the verdict under `[verify N]`, numbered from 1.

```python
joined = "\n\n".join(
    f"""[agent {index + 1}: {task}]
{result}

[verify {index + 1}]
{verdict}"""
    for index, (task, result, verdict) in enumerate(
        zip(subtasks, results, verdicts)
    )
)
```

Refuted results stay in the output. The orchestrating model receives each finding beside its verification so that it can weigh the two together.